# Graders in Prompt Evaluation

A prompt evaluation workflow runs a prompt on test inputs and judges what comes back. The judging component is called a grader. As taught in Claude Academy's Claude with Amazon Bedrock course, a grader receives model output and returns measurable feedback, which acts as an objective signal of quality. The feedback is typically a number from 1 to 10, with 10 meaning high quality and 1 meaning poor quality.

Three main kinds of grader exist, and they differ in who or what does the judging.

**Code graders** evaluate output programmatically with custom logic. Any check that can be programmed qualifies: measuring output length, confirming that certain words are present or absent, validating the syntax of JSON, Python or regex, or computing a readability score. The single requirement is that running the code yields some measurable signal.

**Model graders** hand the assessment to another AI model. After the original output is produced, an additional API request evaluates it. This approach is very flexible and can assess response quality, how well instructions were followed, completeness, helpfulness and safety.

**Human graders** are people who manually review and score outputs. They offer the most flexibility of the three, at the cost of work that is time-intensive and tedious. People are useful judges of general response quality, comprehensiveness, depth, conciseness and relevance.

Scoring one output is not the only job available. Model graders and human graders can also compare two versions.